Long sessions in an interview-practice coach on the Claude API grow slow, and the developer wants to stop sending the whole conversation again on every turn. He adds that idea to an "everything on" test alongside his other speed changes.

The Claude API change that fits is a message thread, which stops re-sending the conversation. It excludes some other latency changes, though, so the all-on test may describe a setup that can't run.

In a measured latency search, which weighs sets of changes (combinations) on the project's eval, changes that can't run together go in alternative combinations and never in one. He first checks what a message thread excludes. Then he builds one combination with the thread and another with the excluded changes, and runs both on each model, effort and thinking configuration carried forward.